**A successful response can still be missing earlier reasoning**

Five turns go to Claude Fable 5.2, and then routing logic sends the sixth to Claude Opus 5. No error appears, yet turn six is answered with less material than the application sent. The reverse handoff behaves differently, because Claude Fable 5.2 reads what Claude Opus 5 reasoned earlier. In the move from Claude Fable 5.2 to Claude Opus 5, whether a router or a fallback caused it, the later turns proceed without Claude Fable 5.2's thinking blocks.